After Claude has answered a Messages API request about an uploaded spreadsheet export or PDF, the upload is still there. Using a file in a message does not end its life, so a developer can reference the same `file_id` again next week. Only deletion or an optional expiry removes it from service. That is the retention rule for anything uploaded through the Claude Files API: files persist until deleted or until their expiry, if one was set, is reached.